An infrastructure engineer is asked to prepare the place where the hosted back-office assistant will run, with network access narrowed to the company's tool server. The quick start for the Managed Agents merchant agent in the anthropics/commerce-agents repository shows both the headers and the request:

```bash
H=(-H "content-type: application/json" -H "x-api-key: $ANTHROPIC_API_KEY"
   -H "anthropic-version: 2023-06-01" -H "anthropic-beta: managed-agents-2026-04-01")
curl -sS https://api.anthropic.com/v1/environments "${H[@]}" -d '{"name": "back-office",
  "config": {"type": "cloud", "networking": {"type": "limited", "allow_mcp_servers": true,
             "allowed_hosts": ["<YOUR_HOST>"]}}}'
```

The calls carry `anthropic-version: 2023-06-01` and, since the Managed Agents API is in beta, `anthropic-beta: managed-agents-2026-04-01`. The environment is posted to `/v1/environments` with a `cloud` config. Its networking type is `limited`, `allow_mcp_servers` is `true`, and the host of the business's MCP server goes in `allowed_hosts`.